**`content_scan` does two jobs**

`content_scan` on a Claude Enterprise plugin version has a double role while content scanning is on. First, it decides whether members can get the plugin during the time that version is served. Second, it decides how the Plugins API answers a request to make that version the served one. Both checks are cleared by `status` `completed` with `assessment` `pass` or `warn`, and also by `null`, which marks a version that was never scanned. Clearing them is not enough for access: installation settings must still make the plugin available to the member.